**I keep getting `403` `compliance_configuration_restricted` from the Claude Tag API, even when I only remove plugins from a Bundle. Aren't removals exempt?**

Not when the organization has a restricted compliance configuration, such as zero data retention. In that case the Claude Tag API, which is in beta for Claude Enterprise organizations only, answers every Bundle `POST` with `403` and `compliance_configuration_restricted`. A request that adds gets it, and a request that only removes gets the identical error.

Some other restrictions do allow remove-only requests, such as storing data outside the US, which may be where the idea came from. This restriction doesn't block deleting a credential or a domain entry. Your Anthropic account team can confirm what your organization can change.